**How long do I have to keep passing a container ID along? Just the very next call?**

Keep sending it for the rest of the loop. In a manual tool-use loop on the Claude Messages API, where your own code issues each request, the rule begins the moment a response has a container: every later request carries that container's ID. Requests that resume a `pause_turn` are included. That stop reason (`anthropic.StopReasonPauseTurn` in the Go SDK) appears when a server-side tool hits its iteration limit, and you continue by re-sending. In Go, store the ID in a variable declared outside the `for` loop, so that both the resume path and the path that returns tool results include it.